# Code review: a session wrapper for a Claude Code self-hosted runner

This wrapper script runs in place of the Claude Code binary on a Linux runner at v2.1.283, in a self-hosted environment (public beta, Team and Enterprise plans). The author's function `server_prompt_text` reads the control plane's appended prompt, and `REST` holds the remaining arguments.

```bash
EMAIL=$("$CLAUDE_RUNNER_CLAUDE_BIN" self-hosted-runner decode-token | jq -r '.act.email')
eval "$(your-sts-helper assume-role --subject "$EMAIL")"
COMBINED="$(server_prompt_text "$@") $(cat /opt/team-instructions.md)"
exec "$CLAUDE_RUNNER_CLAUDE_BIN" "${REST[@]}" --append-system-prompt "$COMBINED"
```

**Line 1, `jq -r`.** This claim gates an auth decision. If it is absent, the helper receives the literal string `null`. Switch to `jq -re`, which exits non-zero, and handle the failure.

**Line 1, `.act.email`.** The session token carries the email only when the creating surface recorded it, and a CLI-dispatched session can lack it. If the exchange truly needs the email, code the missing case. Otherwise key on `act.sub`.

**Missing: creator type.** `act.sub` begins with `user:` for a human and `agent:` for an organization service identity, such as a bot or agent session. Requiring `user:` refuses the second kind, so state whether those sessions get a default credential or an exit.

**Lines 3 and 4.** Once the merged argument reaches 128 KB, the session fails at start with `Session <id> finished: failed — reason: child exited 126: ... Argument list too long`. On v2.1.283 or later, keep the prompt file flags in `"$@"` and add only our text:

```bash
exec "$CLAUDE_RUNNER_CLAUDE_BIN" "$@" --append-system-prompt "$(cat /opt/team-instructions.md)"
```

The control plane's prompt comes first, then ours. Should our file alone reach 128 KB, it belongs in the runner image's `CLAUDE.md`.